A general counsel at a small startup has a few minutes before a meeting and wants to begin using Anthropic's corporate-legal plugin without describing every house format first.

The quick start path of the plugin's cold-start-interview skill fits this. On that path the skill tells Claude to ask only two things. The first is Part 0, the opening block that covers the user's role, practice setting and integrations. The second is which modules, meaning practice areas such as M&A or entity management, are active.

Claude then writes the config, the file that the plugin's skills read from, with `[DEFAULT]` markers on everything else. Those markers show the fields that hold default values rather than the counsel's own answers. The commands are usable as soon as the config is written.